Someone holding hours of footage may want only the highlights, and someone with one long video may want its best moments or a vertical version to post as a Reel, Short or TikTok. These shortening and reformatting jobs are claimed in the Claude marketplace listing of an AI video editor that works in the chat. That editor is the Cardboard plugin.